A museum's ticketing team opens outgoing firewall rules only during scheduled work windows. While writing the runbook for the link between Claude and its exhibit-booking tools, a developer marks one rule "first day only," reasoning that provisioning happens once.

That label is too narrow for an MCP tunnel in Claude Enterprise. The stack's setup component, `setup`, connects to `api.anthropic.com` on 443 TCP during each run that uses a setup token, the credential supplied for a setup run. The first installation is one such run, and a later replacement of the CA (certificate authority) is another. The runbook should either keep `api.anthropic.com` allowed on 443 TCP or list reopening it as a step before every run with a setup token. This rule is separate from the runtime rule for `tunnel-client`, which connects to `elm.relay.anthropic.com` and `maple.relay.anthropic.com`.